**`/bug` in Claude Code**

`/bug`, the Claude Code command for submitting a bug report, changed in two ways with version 2.1.178 on June 15, 2026. First, it began requiring a description before a report could be submitted. Second, it stopped using model-refusal text as the title of the GitHub issue.

```
/bug
```